**Q: My cleanup code calls `.remove()` on whatever `detachVideo` gives back in the Zoom Video SDK for Web. That's always one element, isn't it?**

No. In the Zoom Video SDK for Web, `await stream.detachVideo(userId)` can resolve to a single element or to an array of elements. Here `stream` is the media stream from `client.getMediaStream()`. Your cleanup has to handle both shapes. The Video SDK Web reference in the partner-built Zoom plugin (anthropics/knowledge-work-plugins) tests the result with `Array.isArray(elements)`, removes each item if it is an array, and otherwise removes the one element directly:

```javascript
const elements = await stream.detachVideo(userId);
if (Array.isArray(elements)) {
  elements.forEach(e => e.remove());
} else {
  elements.remove();
}
```